# Foreground sessions and teammates in Code Mode

Running teammates in Claude Code's experimental Code Mode (tool calls made from JavaScript) calls for the in-process display mode when a teammate's split pane reports that the feature is unavailable for background jobs. For your own session, the fix is a foreground launch with no `--remote-control` flag. Both cases show the same reason, which `/status` also displays: `it doesn't work in background jobs`.